The `hiring-review` skill in Anthropic's employment-legal plugin (claude-for-legal repository) tells Claude to check `## Matter workspaces` in the practice-level CLAUDE.md. When `Enabled` is `✗`, the default for in-house users, practice-level context is used. When workspaces are enabled and no matter is active, Claude is to ask the user to run `/employment-legal:matter-workspace switch <slug>` or say `practice-level`. It then loads the active matter's `matter.md`, writes outputs to the matter folder, and is told never to read another matter's files unless `Cross-matter context` is `on`.